**Word counts per section for the initiating-coverage company research doc?**

Task 1 (Company Research) of the initiating-coverage skill, part of the equity-research plugin in Anthropic's financial-services repository, gives each of its nine sections a word range in the output template. Management Team is the longest at 1,000-1,400 words. Company Overview, Company History and Industry Overview each get 800-1,200 words. Products & Services and Competitive Landscape are each set at 700-1,000 words. Risk Assessment runs 600-900 words. The two shortest are Customers & Go-to-Market and Market Opportunity, at 500-700 words each.